**ZDR and HIPAA status of workload authorization grants?**

Not eligible for either, with one exception on the ZDR side. Workload authorization grants are a beta part of Claude Managed Agents that lets an agent call an MCP server as itself. They aren't eligible for zero data retention (ZDR), except for self-hosted Managed Agents under Legacy ZDR. Sessions are stateful resources, and their transcripts persist until you delete them.

HIPAA ineligibility applies to all Managed Agents sub-features, including this one. The applicable endpoints are `/v1/agents`, `/v1/sessions`, and `/v1/environments`.